Changing how a Claude Code cloud session is configured can't be done by editing `~/.claude/settings.json` or `.claude/settings.local.json`, since your copies of those stay on your machine. Two routes work. If the session is one that reads the repository's shared settings, put the key in `.claude/settings.json` and commit it. The other route doesn't depend on that file: define an environment variable on the cloud environment the session runs in.